**I never set a limit for our new hire in Claude Enterprise. Does that mean they have no spend cap at all?**

Not necessarily. The limit that applies to a member is called the effective spend limit, and it is resolved from a hierarchy of scope levels. Someone who has no per-user override (a limit assigned to them individually) inherits one instead. It comes from their group if your organization uses group-based limits, from their seat tier, or from the organization-wide default. They are unlimited only when there is no limit to inherit.

To see what applies to the new hire, call the Spend Limits API's `GET /v1/organizations/spend_limits/effective` and find their row. Its `source` field names the level that supplied the limit.